**Q: External-cause codes on an outpatient injury claim: my understanding is they can normally be skipped. Does icd10-cm-skill agree?**

It does. External-cause codes (V00–Y99) describe how an injury happened. According to Anthropic's icd10-cm-skill, part of the Claude for Healthcare plugin, outpatient claims rarely carry them and most payers don't require them, because the injury code itself carries the claim.

One condition changes the answer. The skill includes external-cause codes when the setting or the payer specifically requires external-cause reporting, and only then. Without such a requirement, they belong on the skill's list of things to leave off the claim.